**What is the anthropics/commerce-agents repository, and who is its CLAUDE.md for?**

The anthropics/commerce-agents GitHub repository is the public reference for commerce agents on Claude. It defines two roles: a shopping agent that a business embeds in its app for customers, and a merchant agent that staff use to run the back office. Each role runs on three paths, which are the Messages API, the Claude Agent SDK and Managed Agents. The repository also holds four runnable vertical examples that show both agents over the same libraries, plus a Claude Code plugin named commerce-builder. Its CLAUDE.md file addresses agents working in the repo, and that audience includes users of the commerce-builder plugin.